**Q: I was planning to log the topic and start time from the Zoom WebSocket message when a meeting gets deleted. Those fields are in there, right?**

Not in the sample that the partner-built Zoom plugin for Claude provides. The event is `meeting.deleted`, triggered when a meeting is deleted, and the plugin's WebSockets event reference shows a short payload:

```json
{
  "event": "meeting.deleted",
  "payload": {
    "account_id": "abcD3ojkdbjfg",
    "object": {
      "id": 1234567890,
      "uuid": "abcdefgh-1234-5678-abcd-1234567890ab",
      "host_id": "xyz789"
    }
  }
}
```

Only `id`, `uuid` and `host_id` appear in `payload.object`, the part of the message that holds event-specific data. The sample has no `topic` and no `start_time`, although both are present in the plugin's sample for `meeting.created`.